A podcast-hosting service posts review comments directly on pull requests from one Claude Sonnet 5 call, with nothing in between to trim them. The prompt says "mention only important problems." Engineers notice that a wrong episode count in a statistics widget went unmentioned, and nobody can say what "important" was supposed to cover.

When Claude Sonnet 5 has to filter its own code-review findings in a single pass, the reporting threshold needs to be concrete. A qualitative word like "important" leaves the bar undefined, and Claude Sonnet 5 might find a bug and then omit it as below that bar. The fix is to name what belongs in the report and what may be skipped:

```text
report any bugs that could cause incorrect behavior, a test failure, or a misleading result; only omit nits like pure style or naming preferences.
```

Under this wording, the wrong episode count qualifies as a misleading result, while a comment about variable names stays out.